The claude-md-improver skill, part of Anthropic's CLAUDE.md Management plugin, has update guidelines whose "What TO Add" list names five kinds of content for a project's CLAUDE.md file. In order, they are commands and workflows discovered, gotchas and non-obvious patterns, package relationships, testing approaches that worked, and configuration quirks. Each of the five comes with a short Markdown example and a one-line reason for including it.